**Q: We want a Slack setup where people can ask Claude about our numbers. Does Anthropic suggest specific channels or tools for that?**

Yes. "The Claude Tag guide for startups," published by Anthropic on November 13, 2026 and written by Michael Segner and Jacqueline Wibowo, includes an example setup for self-serve data. Claude Tag is the product in which a team adds Claude to a Slack channel and tags @Claude to assign work. The example channels are #data-requests, #ask-revops and #metric-definitions. The connectors listed are dbt, GitHub, Metabase, BigQuery, Snowflake, Databricks and Notion. For threads and routines, the guide suggests keeping one question per thread, plus a weekly pre-standup readout, launch and experiment readouts, pipeline failure triage and new question triage.